**Too many permission prompts from teammates**

If a team of Claude Code sessions keeps interrupting you to ask for approval, prepare ahead of the next run. Identify the operations that come up often and allow them in advance, prior to spawning any teammates. This pre-approval lives in Claude Code's permission settings. The advice applies to agent teams, the experimental mode enabled with `CLAUDE_CODE_EXPERIMENTAL_AGENT_TEAMS=1`, where several teammate instances work in parallel under a lead session.